**Q: Customer asks "what's my balance right now?" RAG or tool use with Claude?**

Tool use. Embedding-based Retrieval Augmented Generation (RAG), which retrieves information that was converted into vector representations, is not sufficient for queries that require real-time information. Account balances and policy details are both examples of such queries.

With client-side tool use, you define a tool and Claude signals that it should be used, along with the arguments. Your application runs the actual lookup and returns the outcome in a `tool_result` block, which Claude uses in its reply. This enhances a customer support chatbot's ability to give accurate, real-time responses. RAG still suits a different problem: large amounts of context that are costly to include in every prompt.